# How to Run the Final Pass of a Claude API Latency Search

This procedure closes a measured latency search, in which many speed changes to a Claude API workload are weighed on an eval. By this point two results have been chosen: the fastest eligible configuration at no more than the current cost per task, and the fastest within the cost limit. The baseline is the current setup, and a full pass is an interleaved run over the whole eval, less any tasks set aside.

1. **Assemble the line-up.** Include each result, at most two of the configurations tied with it, and the baseline.
2. **Start a fresh full pass.** Use the tasks that were set aside, if there are any. The figures from this pass are the ones that go in the report.
3. **Check each result against its constraints.** It must still clear the quality bar and hold any limit on the second wait, which is a latency measure limited alongside the one being minimized. When a result fails either test, substitute the next member of its tied set, or the next eligible configuration, and re-run the substitute.
4. **Count the full passes.** Each result and the baseline need three, and this final re-run is one of them. A pass in which kept changes were removed one at a time counts for every configuration that it ran. Label a result with fewer than three as provisional. Other configurations may stay at a single pass, marked indicative.
5. **Apply the changes afterward.** While searching, experimental settings live in the test runner or behind a flag. Once a result is chosen, its changes are made one at a time, or delivered as one patch file each.
6. **Verify in production.** After cutover, read the production timing logs at the latency percentile that the search was optimizing.